A compliance counsel keeps finding places where a new regulation outruns company policy, then loses track of them weeks later when other work piles up. He wants something that holds onto each one until it is dealt with.

That problem is the stated reason for the gap-surfacer skill in the regulatory-legal plugin of Anthropic's claude-for-legal repository: "Gaps get found and then forgotten." A gap is a requirement that the policy library does not fully meet. The skill ingests gaps from the plugin's policy-diff skill, which finds them. It then tracks each open gap with its remediation status until the gap is closed, surfaces what is open and aging, and routes each gap to its owner. Owners are notified through Slack, and every message needs the user's confirmation before it goes out.